Draft is the status of a Model Context Protocol (MCP) Specification Enhancement Proposal (SEP) that has a sponsor and is going through informal review. SEPs are the main way to propose major changes to MCP, each giving a concise technical specification and a rationale. Two conditions define a Draft SEP: a sponsor is attached, and the review under way is informal. Readiness for formal review by the Core Maintainers carries a separate status, In-Review.